# How to keep Claude Code work in a separate git worktree

A git worktree is an additional working directory attached to the same repository. Claude Code gained several ways to use one in February 2026. Check your installed version with `claude --version` before following these steps.

**1. Isolate a whole session.** Version 2.1.49 (February 19, 2026) added a flag that starts Claude in an isolated git worktree:

```bash
claude --worktree
# short form
claude -w
```

**2. Isolate an agent.** Subagents received `isolation: "worktree"` in 2.1.49, which has them work in a temporary git worktree. Version 2.1.50 (February 20, 2026) extended this to agent definitions, where `isolation: worktree` declares that the agent runs in an isolated worktree.

**3. See which agents exist.** The `claude agents` CLI command, added in 2.1.50, was introduced to list all configured agents.

**4. Attach your own setup and teardown.** Hooks are actions that Claude Code triggers on named events. The `WorktreeCreate` and `WorktreeRemove` events arrived in 2.1.50 and allowed custom version control (VCS) setup and teardown when agent worktree isolation creates or removes a worktree.

**5. Know what is shared.** Isolation does not cover everything. Claude began saving useful context to auto-memory automatically in 2.1.59 (February 26, 2026), with `/memory` as the command to manage it. From 2.1.63 (February 28, 2026), project configs and auto memory were shared across git worktrees of the same repository, so a session in one worktree uses the same project configs and auto memory as a session in another.